A university student flying home for the holidays usually opens five browser tabs: a couple of budget carriers, a comparison site and an agency. He suspects he still misses fares, and he would rather just describe the trip once.

With the LetsFG plugin added to Claude, he can ask Claude for the flight in plain words, for example the cities and the dates he has in mind. LetsFG says it then searches every airline in the world, low-cost carriers included, along with the major booking sites and travel agencies. The breadth of that search is LetsFG's own claim on its Claude marketplace listing. For the student, it means one request in the chat takes the place of the separate searches he ran by hand.